**Adapting Anthropic's Python vision example for my app: which half can I delete?** *It has an "Option 1" with base64 and an "Option 2" with a URL, and I'm afraid the second depends on the first.*

Either half can go. The two options are separate Messages API requests that send the same image to `claude-opus-5-6` with the same question, first through the `base64` source type and then through the `url` source type. They are alternatives shown side by side, and your own code should send only one of them.

Keeping Option 2 lets you remove the `base64` and `httpx2` imports, along with the line that downloads and encodes the picture. Keeping Option 1 means you retain those lines and drop the second `messages.create` call.